**Q: My understanding is that with Zoom's Meeting SDK for Web, watching 720p works everywhere, but sending it needs extra browser setup. Is that accurate?**

Yes, that matches the browser support matrix in the `zoom-meeting-sdk-web` skill, part of the partner-built Zoom plugin in the anthropics/knowledge-work-plugins repository. Receiving 720p video is listed as working on Chrome, Firefox, Safari, Edge, iOS and Android, with no condition attached. Sending 720p is also listed for all six platforms, but every one of those entries carries the same condition: it requires SharedArrayBuffer, a browser feature that the skill enables through cross-origin isolation HTTP headers. The skill gives this check for whether a page has it:

```javascript
if (typeof SharedArrayBuffer === 'function') {
  console.log('SharedArrayBuffer enabled!');
} else {
  console.warn('HD features will be limited');
}
```